**Zoom OAuth scopes for recordings, webinars and reports**

Five of the common Zoom OAuth scopes listed in the authentication-flows guide of the partner-built Zoom plugin for Claude deal with recordings, webinars and reports. `recording:read` gives access to recordings and `recording:write` allows managing them. `webinar:read` lets an app read webinar data and `webinar:write` lets it manage webinars. `report:read:admin` is the scope for viewing reports.